**Q: I figured members' personal plugin marketplaces wouldn't appear when I list marketplaces through the Claude API, only the official company ones. Is that so?**

That is mistaken, because both kinds appear. List Plugin Marketplaces, in the Claude API's beta Organization endpoints, lists the plugin marketplaces that Plugins live in:

```
GET /v1/organizations/plugin_marketplaces
```

The results include the organization's own marketplaces and its members' personal ones, ordered newest first. The List Plugins endpoint, `GET /v1/organizations/plugins`, has matching coverage: it returns the Plugins in the organization's own plugin marketplaces as well as those in members' personal plugin marketplaces.